A warehouse scheduling tool written in Go needs one value from a Claude API response. The developer has seen the property in the JSON, yet the response struct has no member for it, so his attempt to reference it doesn't compile. He has started copying the whole struct into a custom type just to add one line.

The Anthropic Go SDK exposes properties that a response struct doesn't define through `ExtraFields`, found under the struct's `JSON` member. `ExtraFields` has the type `map[string]respjson.Field`, so he looks up the property by name and calls `Raw()` on the entry to get its raw JSON as a string:

```go
raw := message.JSON.ExtraFields["my_field"].Raw()
fmt.Println(raw)
```

In this snippet, `message` is a response struct such as the result of `client.Messages.New()`, and `"my_field"` stands for the name of the property he wants.